**Memory files and transcripts in Claude Tag**

Memory files and transcripts are two separate records kept by Claude Tag, which is Claude working in a team's Slack channels on Team and Enterprise plans. Deleting a memory file doesn't delete transcripts. Changing a channel from public to private, or from private to public, doesn't move anything that has already been saved. Deleting Claude Tag's stored data is done at the workspace or channel level.